A message from Anthropic lands in a utility company's security inbox, flagging activity under the company's approved cyber access to Claude that looks abusive. The team lead is buried in a migration and plans to queue it for the next sprint, two weeks out.

That timeline breaks the Cooperation requirement of Anthropic's Cyber Verification Program, which holds at all access levels and for individual grant holders. When Anthropic identifies abuse, the customer has 48 hours to investigate it and must work with Anthropic to remediate it. Misuse inquiries need a response within seven days. The lead should therefore assign someone to the investigation right away. The program's Ongoing Review requirement adds that Anthropic may ask the customer to provide evidence that it complies with the Cyber Verification Program Security Requirements.